**Exercise with solution: find the gap in a structured-output pipeline (Claude Messages API, Python SDK)**

*Setup.* An inventory service asks Claude to turn supplier emails into records. It uses structured outputs so the response follows a schema, and strict tool use for a tool that updates stock levels. Its handler reads `stop_reason`, the field that tells why generation stopped:

```python
match response.stop_reason:
    case "tool_use":
        return handle_tool_use(response)
    case "max_tokens":
        return handle_truncation(response)
    case "refusal":
        return handle_refusal(response)
    case _:
        return save_record(response)
```

*Question.* Which stop reason tied to schemas can reach `save_record`, and what should happen instead?

*Solution.* The value is `schema_enforcement_failed`. A response produced with structured outputs or strict tool use can, in rare cases, fail to match the schema you supplied. On models later than Claude 5.5, this stop reason can report that mismatch.

The handler's weakness is its last branch. `case _` accepts every unlisted value as a complete response, so a nonconforming record would be saved like a good one. Any application that uses structured outputs or strict tools needs its own case for the value:

```python
    case "schema_enforcement_failed":
        return None  # discard; run no tool calls
```

Two rules govern that branch. First, throw the response away rather than saving it. Second, execute none of the tool calls that it contains; here, that means the stock-update tool is not run.

*Follow-up.* The same default branch also swallows `model_context_window_exceeded`, which means the response filled the model's context window and should be treated as truncated. It needs a case as well.